**New to this: after Claude pauses for compaction, is there a special "continue" call in the Python SDK?**

You make another ordinary request. With threshold compaction (a Messages API beta), append the paused response as an assistant turn and call again:

```python
import anthropic

client = anthropic.Anthropic()
messages = [{"role": "user", "content": "Plan my database migration"}]

response = client.beta.messages.create(
    betas=["compact-2026-01-12"],
    model="claude-opus-5-6",
    max_tokens=16000,
    messages=messages,
    context_management={
        "edits": [{"type": "compact_20260112", "pause_after_compaction": True}]
    },
)

if response.stop_reason == "compaction":
    messages.append({"role": "assistant", "content": response.content})
    response = client.beta.messages.create(
        betas=["compact-2026-01-12"],
        model="claude-opus-5-6",
        max_tokens=16000,
        messages=messages,
        context_management={"edits": [{"type": "compact_20260112"}]},
    )
```

Two gaps remain in this minimal version. Its `if` misses pauses where safeguards blocked the summary, since those report `refusal`; looking for a `compaction` block catches them. The API can also pause without writing any summary, in which case you must keep the original messages.